**Q: My older code sends `role_arn` at the top level when it creates Managed Agents sessions on Bedrock. Should I add `execution_identity` next to it? And is that the sandbox's role?**

Replace it instead of adding to it, because a request with both fields fails with a 400 error. In Claude Managed Agents on Amazon Bedrock (`POST /anthropic/v1/sessions`, beta API), the top-level `role_arn` is the older name for `execution_identity`, and new code uses `execution_identity`:

```json
{
  "agent": "<agent ID>",
  "environment_id": "<sandbox ARN>",
  "execution_identity": {"type": "aws_role", "role_arn": "<role ARN>"}
}
```

The field names the IAM role in your account that the session runs as. It is not the execution role of the sandbox that `environment_id` names. Callers signed in through an identity provider (`person_actor`) cannot send either field.